**Session history: location, lifetime and limits**

Claude Managed Agents (beta) session history has a defined location, lifetime and set of limits.

| Property | Value |
| --- | --- |
| Location | Anthropic's servers, outside the sandbox |
| Lifetime | Until you delete the session |
| Limits | The API keys for the workspace, the Developer and Admin roles in the Claude Console, and session deletion |

Keeping the history out of the sandbox is a design decision.